Suppose a script uses the beta Admin API to sign a Claude Enterprise member out everywhere, and an owner later wants a record of it. The place to look is the audit log export, which owners download in claude.ai. Every such request that completes leaves an entry there, under the same event that clicking **Sign out everywhere** records. Searching the export for `org_user_trusted_devices_revoked` finds it.